A private equity vice president can build a detailed financial model without help, yet he faces thousands of loose files for a potential acquisition and has no programmers to turn to. He wants to know whether anyone designs tools for people strong in finance but without developers.

Ed Chu, CTO at BlueFlame AI, described that profile in Anthropic's BlueFlame case study: "Our clients are very sophisticated in terms of finance and analytics, but they often don't have in-house development teams." The case study explains that these lean teams analyze vast amounts of unstructured data, meaning material such as private equity deal rooms full of documents, and so need enterprise-grade tools that don't require technical expertise. BlueFlame builds its platform on Claude, and its features include automated processing of deal room documents.